**Isn't Rovo Max a separate Atlassian product where you type in one task and it does it?**

Not quite, on either count. Rovo Max is a mode of Rovo Chat, Atlassian's in-app assistant, and Anthropic's Atlassian case study describes it as being in early access. Powered by Claude, it takes a goal rather than a task, then plans, reasons and executes across Atlassian tools until it reaches that goal. For context it draws on Teamwork Graph, Atlassian's connected map of the billions of objects spread across a customer's apps. It also runs inside a managed environment in which admins control its packages and its network access.